**`fallback_credit_token` and other API endpoints**

`fallback_credit_token` is the field that carries a refusal's credit into a retry on another model, as part of fallback credit (beta) on Claude Platform. Token counting rejects this field, so it has to be left out of counting requests. The API also offers no endpoint for reading a token or for revoking one. Unless the token came from a message thread, it is stateless, and the API keeps nothing about it.